**Worked example: one developer's session on Claude Code 2.1.280**

A developer opens the Claude Code extension in VS Code after updating to 2.1.280 and types `/status`. The Status dialog, new in that release, lists the session's version, account, model and server details. The model is `claude-opus-5-5`, Claude Opus 5.5, which 2.1.280 introduced as the default Opus model with 1M context, a price of $4/$20 per Mtok (million tokens) and $0.20/Mtok cache reads.

She types `/plan` to switch to plan mode. The same command can send a first planning prompt or show the session's plan. Next, `/skills` brings up the Slash commands dialog, where each skill appears with its source, token estimate and on/off state. `/sandbox` shows the sandbox mode, the unsandboxed fallback and the excluded commands, and `/chrome` would open the Claude in Chrome dialog.

With the change written, she runs `/ultrareview`, which uploads files for a review. Her working folder happens to hold `id_rsa copy` and `kubeconfig (1).yaml`. Since 2.1.280, renamed copies of key files like these also stay on her machine.

Back in VS Code she types `/export` to save the conversation as plain text; copying it is the other option.

Later she asks Claude Tag, Claude in Slack, for a follow-up task in a channel. The thread has Slack's native thread title, Working indicator and Stop button, all added in 2.1.280. The indicator stays up until Claude finishes. When she notices that she described the wrong task, she presses Stop, which interrupts it.